**Docs and Slides capabilities (Claude Enterprise custom roles)**

Docs and Slides are separate capabilities that a custom role can grant on the Claude Enterprise plan. Custom roles define which features are open to members whose role is set to "Custom." Docs gives a member the ability to create docs with Claude Docs, and Slides gives the ability to create slide decks with Claude Slides. Neither is needed for opening shared work: a member without Docs can still open docs shared with them, and a member without Slides can still open shared decks.